**Linking a customer in Linked billing**

Linked billing, a beta feature of Claude Platform OAuth, lets your app bill Claude API requests to a customer's Claude organization. Linking a customer takes three steps. First, your back end creates the user profile, a record that stands for the customer, once and stores its ID. Second, when the person clicks the link button, your back end sends a pushed authorization request to `auth.claude.com` and redirects the browser to the approval page. Third, it checks `state` and `iss` on the callback, exchanges the returned code for a connection ID and OAuth tokens, and stores them.